Jake Brereton, COO at LaunchNotes, described the management problem behind the company's Graph product in Anthropic's LaunchNotes case study. He said, "The macroeconomic environment has forced companies to tighten their belts, which has particularly impacted middle management in product engineering." He added that many engineering managers who previously oversaw teams of five now manage fifteen, yet still need to deliver the same quality of leadership and results.